**Q: Doesn't `limit=20` mean I'll see twenty Claude Message Batches at most? I need all of them, from Python.**

Not when you iterate over the return value. `client.messages.batches.list()` is the Python SDK call that enumerates Message Batches (groups of Messages API requests processed asynchronously), and a `for` loop over it auto-paginates: it carries on from one page to the next until every page has been read.

```python
for batch in client.messages.batches.list(limit=20):
    print(batch.id, batch.processing_status)
```

This loop prints the ID and status of each batch across all pages, with no paging logic on your side. The behavior depends on looping over the returned object itself. Its `.data` attribute holds the current page alone.